A bakery chain wants a Claude agent to draft its flour and dairy orders every Friday evening, California time. The developer had planned to keep a small server alive just to act as the alarm clock.

Claude Managed Agents (beta) covers this with a scheduled deployment, which lets an agent start sessions on its own on a recurring schedule. The deployment's `schedule` holds an `expression` and a `timezone`. The expression is standard POSIX cron with five fields, in the order `minute hour day-of-month month day-of-week`. The timezone is an IANA identifier such as `"America/Los_Angeles"`. For Fridays at 8:00 PM, the schedule object is:

```json
{
  "type": "cron",
  "expression": "0 20 * * 5",
  "timezone": "America/Los_Angeles"
}
```

If the developer is unsure whether the five fields say what was intended, the Claude Console can generate and validate cron expressions before the deployment is created.